A retired bookkeeper who helps his allotment society with its accounts is uneasy about software running code he cannot see. He wants to watch the work, interrupt it and check it afterward.

Claude's code execution and file creation feature gives him four controls. He can turn the feature on or off at any time. While Claude works, it gives user-friendly summaries of its actions. He can stop those actions whenever he likes, and he can review and audit what Claude did inside the sandbox, its isolated computing environment.

On his Free plan, the switch is in Settings > Capabilities on the web or Claude Desktop. On Claude for iOS or Android, he opens the side menu, taps the gear (or his initials or photo), selects "Capabilities" and toggles Code execution and file creation. Anthropic recommends monitoring Claude's work while the feature is in use.